**Getting more than 20 Claude Code usage records per page**

A request to the Claude Code Usage Report (`GET /v1/organizations/usage_report/claude_code`, in the Claude API's beta organization endpoints) returns 20 records per page by default. An organization with many Claude Code users can raise the page size as high as 1000 records, or lower it to as few as 1. The page size is controlled by the optional query parameter `limit`, as in this request for the largest allowed page:

```
GET /v1/organizations/usage_report/claude_code?starting_at=2026-07-01&limit=1000
```